A device-management engineer at a logistics firm pushes Claude Desktop settings to laptops through MDM. The company is leaving Salesforce's beta, whose `headless-360` server retires on March 8, 2027, and she needs to point the laptops at the place where the new Salesforce plugin is published.

That place is set by the plugin marketplace entry, which tells Claude Desktop where to fetch the plugin. She changes the Salesforce entry in the `allowedPluginMarketplaces` key of the managed configuration to the current values:

```json
{
  "source": "github",
  "repo": "salesforce/salesforce-skills",
  "ref": "claude-prod-ga"
}
```

An admin working in the Enterprise Admin Console makes sure instead that **Ref** is `claude-prod-ga` on the **Plugins** page under **Desktop 3P**. The MCP server entry and any copies in a group's permission policy must change too. The beta's plugin then stops working, and each user installs and connects the new one.